In a GitHub Actions job, the first `ant` command against Claude Platform may succeed while the second is rejected. This happens when Workload Identity Federation is configured through flags or environment variables, because each command then performs a new exchange with the same identity token. GitHub Actions tokens include a `jti` claim, and Anthropic's default is to accept such a token a single time. The fix is to reuse a cached access token across commands by configuring a federation profile.